Version 1.22.0 of the Anthropic CLI (`ant`) was released on 2026-08-06 with a single API entry covering four features. It added support for session budgets, for the advisor tool, for pinned inference location, and for skills auto-loading from GitHub. It came between version 1.21.0 (2026-07-24) and version 1.23.0 (2026-08-13).